**Status `3`: an incomplete `axt-verify` run**

Exit status `3` marks an `axt-verify` check of the Access Transparency transparency log (beta) that could not finish. Run it again; the `run` command has already stored what it verified in the state file. The causes are network errors, rate limiting or server errors that outlasted the retries, an unexpected response, a state or `--save` file that could not be written, and an `events FILE` event whose index no published checkpoint covered during the wait. After any run has succeeded, escalate a status `3` that persists.